`Records[]` holds the rows of an Amazon Redshift Data API result, and each cell is a single-key object whose key gives the JSON type. The redshift-api skill in Anthropic's claude-tag-plugins repository maps the keys this way: `stringValue` for varchar, char, text, date, timestamp, numeric and super; `longValue` for int2, int4 and int8; `doubleValue` for float4 and float8; `booleanValue` for bool; `blobValue`, a base64 string, for varbyte; and `isNull` set to `true` for any NULL.

```json
"Records": [
  [{"longValue": 42}, {"stringValue": "foo"}, {"isNull": true}]
]
```